**Receipts copied into a spreadsheet every Sunday**

Nadia is a freelance designer who codes, and she retypes amounts from emailed receipts and invoices into a spreadsheet each week. The Financial Dashboard example for the TypeScript email agent demo in `anthropics/claude-agent-sdk-demos` sketches an automated version. It comes from the demo's UI State and Components Specification, a design spec rather than a record of shipped features.

The persistent data, called UI state, uses the ID `financial_dashboard` and starts as:

```typescript
{ expenses: [], income: [], categories: {}, monthlyTotals: {} }
```

A listener, a script that updates state from emails, named `finance-email-tracker.ts` auto-extracts data from receipts and invoices. Three React components display it: `spending-chart.tsx` charts monthly expenses, `category-breakdown.tsx` draws a pie chart by category, and `transaction-table.tsx` is a sortable table. The action `add-expense.ts` adds an expense manually, `categorize-expense.ts` re-categorizes one, and `export-financial-data.ts` exports to CSV for Nadia's spreadsheet.